Effective, deficiency, significant deficiency and material weakness are the four overall assessments that a SOX control test can reach. The workpaper states one of them along with its basis, an impact assessment for exceptions, and any compensating controls considered. It is preceded by a record of the population and its size, the sample selection details, item-level pass/fail results with the evidence examined, and full descriptions of exceptions. In the audit-support skill of Anthropic's finance plugin, these parts are called conclusion and test execution.